Next week an associate at a fund of funds sits down with the manager of a fund his firm invested in. He has the latest report but no list of what to ask.

The Chronograph LP plugin for Claude includes `chronograph-gp-meeting-prep` for this. It prepares an LP (limited partner, the investor) to meet their GP (the fund manager). The direction matters: it is an LP-side skill, and the user is the LP, not the GP. The associate qualifies because in this meeting his firm is the investor; the manager across the table is not its intended user.

It does three things in preparation. It reviews the fund's latest reporting, surfaces what changed from one period to the next, and drafts prioritized questions for the GP meeting.